**An upgrade with 90 days left stores no new key**

A new environment key is written only when the one that the self-hosted Claude Managed Agents charts created has 60 days or fewer remaining. An upgrade at 90 days remaining therefore doesn't count as a renewal. Inside the window, go to the top directory of the archive for the installed release and run the only thing that renews the key:

```bash
helm upgrade cma-server kubernetes/server/chart --namespace cma-server -f cma-server-values.yaml --wait
```

To learn whether the window has opened, read the expiry with `kubectl -n cma describe secret cma-environment`, which describes the Secret that holds the key.